`leaf_index` is the required integer query parameter of `GET /v1/compliance/transparency_log/inclusion?leaf_index={index}`, the Compliance API endpoint that returns a Merkle inclusion proof for an Access Transparency event in the beta transparency log. It gives the event's position in the log and must be zero or greater. Its value is the `transparency_log_leaf_index` that the Activity Feed served on the event. Omitting it, or sending anything other than a non-negative integer, returns `400`. The endpoint also takes `organization_id`, an optional string.